Shoppers open a garden-center chat with "hello there" and stare at a typing indicator. The developer added "Answer right away, no deliberating" to the prompt, but the pause remains, and the small talk costs more than expected.

The chat runs Claude Fable 5.2 at `high` effort, the Claude API default. At `high` and above, this model thinks before almost every reply, a greeting included. The prompt line is the wrong tool: in Anthropic's testing, an instruction to answer directly without deliberating didn't stop Claude Fable 5.2 from thinking at `medium` and above. Use a lower effort for the easy turns instead. Where available, per-message effort (beta, `mid-conversation-output-config-2026-07-01` header) changes the level within a conversation and keeps the prompt cache. Otherwise, set a new top-level `effort` value on the next request, which can invalidate the cached messages.